Low-priority skills in Claude Code use up part of the character budget of the skill listing, which carries skill names and descriptions into Claude's context. You can reclaim that space for other skills by having the less important ones listed by name with no description attached. To do this, give each of them the value `"name-only"` in the `skillOverrides` setting, as in this entry for a `summarize-changes` skill:

```json
"summarize-changes": "name-only"
```